A shipping-label checker uses Claude behind the scenes, and its developer would like a single approved identity for the entire product rather than onboarding each merchant first. He had planned to create the workspace from a script.

On Claude Platform, that identity is a user profile for the whole application. The Claude Console can request Anthropic's approval of it, so a company needing this approval creates its Enterprise Frontier Safeguards (EFS) workspace in the Console, not with the Admin API. He follows **Create workspace** on the Workspaces page and selects **Enterprise Frontier Safeguards**. If the page asks a question about end users, he answers by applying Anthropic's test for promptable and non-promptable offerings. After a **No**, he either picks a user profile for the whole application or lets setup create one, which sends his answer to Anthropic.